Seeing `tool_set_changed` with kind `tools_changed` tells you that the `tools` array of a Claude API conversation gained or lost an entry after the first request. That edit breaks preserved thinking, because replayed `thinking` blocks verify only when the conversation before them is unchanged. Common triggers include a plugin or MCP server that connects late, a provider that disconnects, and a permission that changes. The baseline remedy is to declare the complete tool set when the conversation starts.